Narrowing a question, limiting it to a single tool, and stating precisely what you need are the suggested responses when Claude is slow to answer a question about company knowledge. The delay might come from connected services that are under heavy load, from a network connectivity problem, or simply from the time needed to cover many large data sources. This advice applies to Claude's enterprise search project ("Ask Your Org"), which is available on Team and Enterprise plans.